The Claude Agent SDK was evaluated by Cresta against the work that Conductor, Cresta's agent builder, needed to perform: tasks with multiple steps, substantial context, and repeated tool use. The team's review covered data privacy, tenant architecture, organization-level key distribution, controls, and observability across the implementation. The SDK serves as the general-purpose execution harness beneath Conductor.